**Calling the legacy Usage & Cost Reports without an SDK method**

*Is there a package version I need to upgrade to? My finance script has to hit `cost_report` on Claude Platform, and autocomplete in my Claude SDK client offers nothing for it.*

The gap is expected. Claude Platform's `usage_report` and `cost_report` endpoints, known together as the legacy Usage & Cost Reports, are not part of the Claude Platform SDKs. Both are curl-only, so your finance script has to send the request with `curl` instead of through an SDK client. Before you build on them, keep in mind that these two endpoints carry the legacy label, and check that the platform you run on is one that offers them.